Sign-up at a brewery-management startup runs every new account through the same qualification gate, and the developer suspects the gate is too strict for one feature. The startup offers Enterprise Frontier Safeguards (EFS) to its own customers, known as end customers, through a brewing-advice chat and an automatic batch-log formatter, both on Claude Platform.

EFS eligibility is set per offering, according to whether it is classified as promptable or non-promptable. For a promptable offering, such as the chat, EFS can go only to eligible end customers, and they have to be eligible when first served. The gate belongs there. For a non-promptable offering on Claude Platform, such as the formatter, all end customers can be served. Eligibility is required only of those who store their own safety data and review their own Safety Cases.